`/client-comms-log --summary` is the condensed-read mode of the client communications skill in Anthropic's legal-clinic plugin, found in the claude-for-legal repository. It produces one paragraph covering the most recent contact, total entries, the common medium, open action items on the student side and unanswered communications. The plugin's `/semester-handoff` skill depends on it: handoff memos read the `--summary` output for each case and use it to populate their communications-history section.